Claude Tag's mention-only setting, which makes Claude reply in a Slack group DM only when someone mentions it, can't be applied in two cases. The first is channel-only access: a Slack guest is in the group DM, and Claude runs there with channel-only access. The second is blocked member edits: an admin set **Channel member edits** to **Block** for the workspace or the organization.